**How to ask Claude about a PDF that is hosted online (Python SDK)**

When a PDF already lives at a URL, the source to choose in the Messages API is the URL itself. The steps below use the Anthropic Python SDK and the model `claude-opus-5-6`.

1. Confirm that the platform accepts URL sources. Amazon Bedrock and Claude Models on Google Cloud (Google managed) take base64 sources only, while the Claude API has no such restriction.
2. Build a user message with a `document` content block whose source has the type `url`.
3. Add a text block after it with the question.

```python
import anthropic

client = anthropic.Anthropic()
message = client.messages.create(
    model="claude-opus-5-6",
    max_tokens=1024,
    messages=[
        {
            "role": "user",
            "content": [
                {
                    "type": "document",
                    "source": {
                        "type": "url",
                        "url": "https://assets.anthropic.com/m/1cd9d098ac3e6467/original/Claude-3-Model-Card-October-Addendum.pdf",
                    },
                },
                {"type": "text", "text": "What are the key findings in this document?"},
            ],
        }
    ],
)

print(message.content)
```

4. Read the result. The analysis comes back as text blocks in the response's `content`, and the `usage` object reports the tokens consumed as `input_tokens` and `output_tokens`.

This request can fail for an organizational reason that has nothing to do with the code. An admin of the organization is able to switch off PDFs by URL in the Claude Console, and once that is done, URL-based requests return the error code `organization_media_urls_disabled`. In that case, deliver the same PDF as base64 data in the request, or upload it through the Files API and pass its `file_id`.